**My MCP client declares `refresh_token` and requests `offline_access`. So I can count on a refresh token in the response, yes?**

No. Model Context Protocol proposal SEP-2207, created on 2026-02-04, states that MCP clients MUST NOT assume a refresh token is guaranteed by either signal: advertising `refresh_token` in `grant_types` client metadata, or requesting the `offline_access` scope. The Authorization Server keeps its discretion and decides on the basis of its own policies, so it may return no refresh token even when you did both. Your client therefore has to cope with a response that lacks one. Since SEP-2207 is preserved as a historical record of the accepted design, verify the present rule in the current MCP specification and its changelog.